The `operation` field on a memory version in Claude Managed Agents takes one of three values: `created`, `modified` or `deleted`. A memory version (`memver_...`) is an immutable snapshot scoped to a single memory, meaning one text file in a memory store (public beta). One is produced for every mutation of that memory. Together the versions form an audit trail, and they make point-in-time rollback and redaction possible.